A team running a contract-summary service on the Claude API has tested six setups with different models and effort settings, and the debate over which one to ship has stalled. One engineer wants the cheapest setup and another wants the highest scorer.

A plot settles the choice. Give each tested configuration one point, with its eval score on one axis and its cost per task on the other, then take the Pareto frontier: the configurations that no other configuration beats on both score and cost. The production cutover decision reads from that frontier.

Cost is measured per completed task because a model with a higher token price may finish in fewer turns, while a cheap model that fails bills its tokens and then the retry. For the cutover itself, the bar is around fifty cases and at least five trials per configuration.